**Q: All our Claude Enterprise MCP tunnels use a CA we issued ourselves, spread across Helm, Argo CD and Docker Compose. Is rerunning setup the same everywhere?**

No, with your own certificate authority (CA) each tool differs:

- **Helm:** when neither the first install nor an upgrade failed, leave the release installed and apply the change, adding `--set setup.force=true` after `-f values.yaml`.
- **Argo CD:** set `setup.skip: false`, start a full sync, then set `setup.skip` back to `true`.
- **Docker Compose:** no token is needed, so run only the command below from the deployment directory, and only on the first host.

```bash
docker compose run --rm -T setup
```

Keep the `mcp-tunnel` Secret or `data/` throughout. Research preview tunnels need release 3.0.0 or later.